Reviewing a junior colleague's draft, a senior research editor finds a line about an analyst downgrade and asks where it came from. He wants to open the original article himself.

When the draft comes from the `earnings-preview-single` skill in the S&P Global plugin (in Anthropic's anthropics/financial-services repository), the link should already be on file. The skill states that every result from the Kensho Grounding `search` tool includes a source URL for the underlying article, report or data page. It marks capturing these as critical and tells Claude, "You MUST record the URL alongside each finding." In `/tmp/earnings-preview/kensho-findings.txt`, each finding is paired with its link:

```
FINDING_1: [key finding or excerpt]
URL_1: [source URL from search result]
SOURCE_1: [publication name, date if available]
```

This fits the skill's wider rule that every piece of information in the report must trace to a Kensho `search` call or a `kfinance` MCP function call.